A single question typed into an MCP (Model Context Protocol) chatbot can lead to several rounds of tool calls before an answer comes back. The Rust client from the 2026-07-28 tutorial puts an upper bound of ten such rounds on each query. That bound is separate from the token cap and from the HTTP timeout, which have their own constants, and it is declared as a `usize` named `MAX_TOOL_TURNS`:

```rust
const MAX_TOOL_TURNS: usize = 10;
```